A subtitle-translation service marks a job as finished only when its agent session leaves the `running` status. After a failure appeared on one session's event stream, the job has sat in the "in progress" column, and the developer suspects a platform bug.

It is expected behavior. In Claude Managed Agents (beta, header `managed-agents-2026-04-01`), a session created with async tools through the `async_tools` field can stay `running` after a `session.error` event for as long as scripts are open. Many errors stop the agent but leave its scripts open.

The service therefore shouldn't rely on a status change to notice failures. It should watch the stream for `session.error` events. When it wants the open scripts to end, it interrupts the agent with a `user.interrupt` event.